**Checking calls that `bypassPermissions` approves**

A TypeScript Claude Agent SDK app running with `permissionMode: 'bypassPermissions'` approves calls that its `canUseTool` callback never inspects. A `PreToolUse` hook does run for those calls, so it is the place to move the callback's checks. The app flags this situation with the `CLAUDE_SDK_CAN_USE_TOOL_SHADOWED` warning, which in this case opens with `canUseTool will not be invoked: permissionMode 'bypassPermissions'`.